Before next week's upgrade, a platform engineer at a seed wholesaler worries about one Helm value. The company's order-lookup assistant uses an MCP tunnel in Claude Enterprise, and after setup passed, the team deleted the Kubernetes Secret that stored the setup token:

```bash
kubectl -n mcp-tunnel delete secret tunnel-setup
```

The install's `certificates.setupTokenSecret` value is still set. The engineer considers either removing the value or recreating the Secret so that the upgrade has something to find.

Neither is called for. Leave `certificates.setupTokenSecret` in place for that install, since later upgrades and syncs work without the Secret, and a running install doesn't need the token at all.

What does deserve a check is whether the token was revoked. Deleting the Secret doesn't revoke it, so an Owner must do that under **Setup tokens** on the tunnel's page.